Before a quote goes out, someone has to ask whether the job can be delivered by the date the customer requested, given the work the plant has already committed to. In Anthropic's Claude for Manufacturing plugin, Claude is told to answer exactly that one question by reading the plant's planning or schedule export. The instruction lives in the `quote-build` skill, in the reference file `reference/date-and-load.md`.